A user who wants Claude to ask before its first action on a site not yet allowed sets the message box permission to Manual. One who prefers automated safety checks ahead of most actions picks Auto. Blocking of some high-risk sites is a further safeguard. These protections are shared by Claude in Chrome, the extension for the user's own Chrome, and the built-in browser in Claude Desktop. If the message box displays **Chat** and **Cowork**, the interface is the legacy one, and the labels read **Manually approve** and **Automatically approve** respectively.